**Fix the files or accept the concern**

Deciding between correcting a plugin and accepting what its content scan flagged starts with knowing what was flagged. Correcting it means editing the files and storing a new version. Accepting it means allowing the failed scan in claude.ai. The choice arises when the Plugins API shows the version's scan as `completed` with `fail`, and the main concern appears in `reason` inside the version's `content_scan` object.